# How to Propose a Flag Ramp-Down with the On-Call Kit

In Anthropic's On-Call Kit (anthropics/oncall-kit), Claude investigates incidents and a human decides what to do. The kit's example deploy-rollout triage reference applies that split to feature flags. These steps follow it when the likely fix is ramping a flag back down.

1. **Read prior lessons.** Before theorizing about a cause, check `lessons.md` for entries tagged `#deploy-rollout`.

2. **Read the flag history.** Claude may look at flag state and change history through the `flags` binding, since a flag change belongs on the incident timeline just as a deploy does. Reading is the limit: under rule 1 of the kit's CLAUDE.md, Claude never touches a flag itself.

3. **Set the urgency.** A regression actively hurting users, or deploys blocked fleet-wide, is page-severity per `ONCALL.md`. One service's stuck deploy with a workaround available gets a business-hours ping to the service owner.

4. **Write a plan, not an action.** The proposal lists:
   - current %
   - target %
   - step size
   - hold time per step
   - the one metric to watch at each hold
   - the abort criterion

   The reference's fictional abort criterion reads: "checkout error rate not back under 2% within 10 min of the first step → stop and page the owner".

5. **Let the human execute.** A person carries out each step of the ramp.

6. **Verify after every step.** Once the human has made a change, verification is the bounded three-check watch (step 9 of triage), run against the metric named in the plan.

The kit is a reference implementation that is not maintained, and the deploy-rollout file's content is fictional example material that teams are expected to replace with their own.